**Claude's file-generation Skills in financial reporting**

Claude's Excel, PowerPoint and PDF Skills let it produce professional financial documents, and they are the same Skills that power Claude Creates Files. The Claude Cookbook notebook "Claude Skills for financial applications", published on October 15, 2025, applies them through the beta Messages endpoint with the Anthropic Python SDK (2.0.0 or later) and the model `claude-sonnet-5-5`.

The Excel Skill, identified as `xlsx`, produces workbooks with several sheets in which formulas, formatting and charts are included automatically. A financial dashboard is a typical product: Profit & Loss statements with year-over-year comparisons, balance sheet analysis, cash flow tracking and visualizations of key performance indicators (KPIs). Building such a workbook manually would typically take hours.

Presentations come from the PowerPoint Skill, `pptx`. It creates professional decks with multiple slides, charts and formatted text, the kind of material shown at a board meeting or sent as an investor update. The notebook's example is a four-slide executive summary of Q4 2024 results that covers highlights, profitability trends and key takeaways.

Generation takes minutes. The notebook's estimate for a simple two-sheet Excel dashboard is roughly 1-2 minutes, and it gives the same 1-2 minute figure for the four-slide deck.

The formats differ in how they handle complexity. The authors reported PowerPoint and PDF generation to be very reliable for complex content. Their Excel advice is different: a complex dashboard is better delivered as several focused workbooks than as a single complex file.